`eager_input_streaming` decides when a large tool parameter starts to appear in a streamed Claude API response. Absent the field (and the `fine-grained-tool-streaming-2025-05-14` beta header), the client gets nothing for that parameter until Claude has generated all of it. At `true`, delivery begins as Claude starts the parameter. The fragments also tend to be longer and break mid-word less often. Strict tools are an exception and may arrive in larger parts or all at once.